**Q: I assume that if Claude, using the ad-manager skill in Anthropic's Small Business plugin, suggests cutting a budget by 30%, I just approve the percentage and it goes ahead. Is that how it works?**

No. The ad-manager skill tells Claude that every executed budget change must state the absolute monthly dollars before and after. A percentage is still allowed, but in the skill's words, "It just cannot travel alone." A prompt like this one is marked as bad:

```
Recommend reducing the retargeting budget by 30%. Proceed?
```

The reasoning is that "Cut it by 30%" is a number an owner cannot feel. An owner may approve it, see the bill later, and realize they agreed to something they never pictured.